**A colleague told me Anthropic proved its Claude SWE-bench Pro results are free of memorization. Can I repeat that?**

That overstates it. SWE-bench Pro is a public coding benchmark, and models can reproduce parts of its tasks from training, an effect called recall. A model judge found strong signs of it on some problems, so Anthropic removed those and recounted its comparisons of caching, models, effort, upgrades and re-run policies.

Every comparison kept its direction, and every tie remained a tie. Score gaps shifted by less than 2 points, and no cost ratio changed by more than 11% of its value. Models might have seen the unflagged problems as well, though, so the recount doesn't rule out an effect of recall.